A developer at an event-planning software company writes a cleanup checklist for when a client leaves: archive the workspace, delete the client's profile, remove the client's encryption key entry from Anthropic. The first two items look routine, so the third is assumed to be possible too.

Once the key has been attached, the third item can't be done. For Enterprise Frontier Safeguards (EFS) on Claude Platform, attaching a customer's key to the workspace linked to that customer is permanent. Anthropic's record of the key can't be deleted, and that remains true after the workspace is archived and the user profile is deleted. The customer's key is optional, so the decision belongs before workspace creation, where the key is chosen in the Claude Console or passed as `external_key_id` in the Admin API.